All outbound traffic from a university library's research-assistant backend goes through a gateway that forwards only the headers on an approved list. The developer adding per-student logins for citation tools has to tell the network team what must get through and why.

The feature is vaults in Claude Managed Agents, which register an end user's third-party credentials once so that sessions can reference them by ID. Vaults are in beta on every model and require the beta header `managed-agents-2026-04-01`. Beta headers give access to experimental features and new model capabilities before they become part of the standard API. No choice of model removes the requirement, so the gateway has to pass the header along. In the Python SDK the calls live under `client.beta`:

```python
vault = client.beta.vaults.create(
    display_name="Priya",
    metadata={"external_user_id": "usr_lib042"},
)
```